A platform engineer sees that some of his commands need his personal login inside a container. To save typing, he considers turning that on for every command in his shell session.

In Anthropic's openshell-policy quickstart, that shortcut would break a rule. When the NVIDIA OpenShell gateway runs in Docker, tools run in an ops container through `scripts/ops`. Commands that call the API with the user's own credentials need the `ant auth login` profile in that container, and `OPS_ANT_PROFILE=1` mounts it read-only:

```sh
OPS_ANT_PROFILE=1 scripts/ops make reviewer
OPS_ANT_PROFILE=1 scripts/ops make demo
```

It must never be set for the dispatcher, the service that polls for work and admits sessions to sandboxes. The dispatcher runs on the environment key alone, so it is started without the variable:

```sh
scripts/ops make dispatcher
```

He should set it per command, as shown.